An IT administrator sets up cloud environments for his company's Claude Code on the web users. He wants an environment to reach a chosen list of domains, such as an internal package mirror, and he has been telling developers to fill in that list themselves in the environment dialog on claude.ai/code.

He can do it from admin settings. Claude Code 2.1.271, released on September 14, 2026, added a Custom network access option to the Cloud environments editor in the admin settings of Claude Code on the web. It offers the same allowed-domains list that the environment dialog on claude.ai/code offers.

The steps are to open the Cloud environments editor in admin settings, pick the Custom network access option for the environment, and enter the domains in the allowed-domains list.